# Practice problems: comparing model lists for mid-conversation system messages

A mid-conversation system message is a `{"role": "system"}` message added to `messages` in the Claude Messages API at the point where a new instruction should take effect. Model support varies by platform. Work each problem before reading its solution.

**Problem 1.** Claude Models on Google Cloud (Google managed) supports the feature across five model families. Give the size of each group and the total.

*Solution.* Fable contributes three (5.2, 5.1, 5), Mythos three (5.2, 5.1, 5), Opus four (5.6, 5.5, 5, 4.8), Sonnet two (5.6, 5.5) and Haiku one (5.5). The sum is thirteen, all through the Messages API. Microsoft Foundry (hosted on Anthropic) shares this list.

**Problem 2.** Amazon Bedrock (bedrock-runtime) has twelve models. Write them out and state the condition attached.

*Solution.* Claude Fable 5.2, 5.1 and 5; Claude Mythos 5.2 and 5.1; Claude Opus 5.6, 5.5, 5 and 4.8; Claude Sonnet 5.6 and 5.5; Claude Haiku 5.5. The condition is that calls use InvokeModel rather than Converse.

**Problem 3.** Subtract the answer to Problem 2 from the answer to Problem 1.

*Solution.* One model remains: Claude Mythos 5. It is the single entry that the Google managed platform and Anthropic-hosted Foundry have and bedrock-runtime lacks.

**Problem 4.** Microsoft Foundry (hosted on Azure) lists six models, all of which also appear for Microsoft Foundry (hosted on Anthropic). Which models make up the difference?

*Solution.* Thirteen minus six leaves seven. Six of them are the complete Fable and Mythos groups: Claude Fable 5.2, Claude Fable 5.1, Claude Fable 5, Claude Mythos 5.2, Claude Mythos 5.1 and Claude Mythos 5. The seventh is Claude Opus 5.6.